# Side by side: the same requests with the mode off and on

Orchestration mode is a session-level switch in Anthropic's Python example for the Claude API, which uses `claude-opus-5-6`. It is not an API parameter. The application turns it on and off with mid-conversation system messages, available on the models and platforms that support them. The table shows what the description of `Workflow`, the tool that runs subtasks as parallel agents, prescribes in each state.

| User request | Mode off | Mode on |
|---|---|---|
| "Thanks, that helps." | Solo | Solo (conversational turn) |
| "Fix the typo in this comment." | Solo | Solo (trivial mechanical edit) |
| "Review `parser.py`, about 300 lines." | No workflow, none was requested | Workflow by default |
| "Use a workflow to review `parser.py`." | Workflow permitted | Workflow |
| "Audit this large codebase." | No workflow, none was requested | Workflow by default |

**Reading the left column.** Without a system message confirming the mode, only an explicit request from the user for a workflow unlocks the tool.

**Reading the right column.** A system message confirming the mode makes the opt-in standing. The description then instructs the model to author and run a workflow for every substantive task and to lean toward verifying findings adversarially. The right column stops applying once a system message says the mode is off.

**Sizing.** The granularity guidance is worded without reference to the mode. Each subtask is scoped to a distinct concern, component or question, rather than to a line or a file section. The `parser.py` review would rarely need more than about ten subtasks, and the broad audit can justify a higher count. Since every fan-out multiplies token usage, the mode is best reserved for work worth that cost.